**Q: My Zoom Video SDK build on Windows fails with `error LNK2019: unresolved external symbol "CreateZoomVideoSDKObj"`. I figure I'm missing another `#include`. Which header is it?**

A header is not the issue. The Zoom plugin's Build Errors Guide, in Anthropic's knowledge-work-plugins repository, says this error means that the SDK library is not linked, so the fix lies in the Visual Studio linker settings. It takes two steps for the Zoom Video SDK for Windows. First, add the SDK's library folder to Additional Library Directories:

```
$(SolutionDir)SDK\lib
```

Second, add the library file to Additional Dependencies:

```
sdk.lib
```

The first setting is under Linker → General, and the second is under Linker → Input.